Pinning a Google Cloud rule to one Claude Tag subject doesn't always limit access to a single Slack channel. Tokens from several sessions, including ones in other public channels, can carry the same subject and will all be accepted. This happens when the pinned agent (Claude's identity in a channel) belongs to a public channel that has been shared inside an Enterprise Grid, because other sessions, for example in public channels shared that way too, can then use its agent ID.